**Q: I assumed every Agent Skill that executes anything must have a `scripts/` folder. Mine only runs a linter someone else published. Do I really need a wrapper script?**

No wrapper is needed, and no `scripts/` directory either. When an existing package already does what your Agent Skill needs, reference it directly in the `SKILL.md` instructions as a one-off command. Many ecosystems have a tool that resolves dependencies automatically at runtime:

| Ecosystem | Tool |
|---|---|
| Python | `uvx` or `pipx` |
| npm / Node.js | `npx` |
| Bun | `bunx` |
| Deno | `deno run` |
| Go | `go run` |

For a Python linter, the whole instruction can be `uvx ruff@0.8.0 check .`, and for a JavaScript one, `npx eslint@9 --fix .`. Pin the version as these examples do, and state in `SKILL.md` which tool the environment must have.